**Test a Telemetry Destination on Google Cloud (Anthropic managed)**

On Google Cloud (Anthropic managed), the Claude API's beta Test a Telemetry Destination endpoint is reached through `claude.googleapis.com`. The URL includes the Google Cloud project, and the bearer token is an access token printed by gcloud. The POST is empty.

```bash
curl https://claude.googleapis.com/v1/projects/$ANTHROPIC_GOOGLE_CLOUD_PROJECT/locations/global/claudeOrganization/invoke/v1/organizations/telemetry_destinations/$DESTINATION_ID/test \
    -X POST \
    -H 'Content-Length: 0' \
    -H 'anthropic-version: 2026-10-21' \
    -H "Authorization: Bearer $(gcloud auth application-default print-access-token)"
```